**Design note: turning off telemetry from a Claude Desktop bootstrap server**

Goal: have our bootstrap server, the HTTPS endpoint that returns each user's Claude Desktop configuration, disable both kinds of telemetry, and understand when devices honor the change. The response gains two keys:

```json
{
  "disableEssentialTelemetry": true,
  "disableNonessentialTelemetry": true
}
```

*Detection.* A running app notices the new values during a background re-check and confirms them with a second check roughly 30 seconds afterward. When both checks agree, the change takes effect in the manner assigned to that setting: with no restart, at once plus a restart, or only after a restart.

*Timing.* In Claude Desktop 20.24353.0 or later, setting either key to `true` is in the middle category. It starts to apply before the restart, and the app still prompts for one. Three plugin MCP server edits behave alike on those versions: setting `allowedPluginMcpServers` for the first time, removing entries from it without adding any, and adding entries to `deniedPluginMcpServers`. Those edits don't start early when a new `managedMcpServers` entry is waiting for that restart. The restart matters because running work can keep its access to servers until it happens.

*Next launch.* Both telemetry keys are among the values that a device saves from the last response it applied and uses until a new response is applied. The same record keeps `deploymentOrganizationUuid`, `deploymentDisplayName`, `disableDeploymentModeChooser`, `microsoftAuthBroker`, `modelCatalogUrl`, and `quickEntryDefaultShortcut` when the response sets them, plus some restrictions that the response turns on, for example `isLocalDevMcpEnabled` set to `false`. Signing out deletes the record.